**Traffic that a `navigate` check never sees**

A page loading its own resources, a redirect to another host and a link that Claude clicks have one thing in common in Claude's beta browser toolset (Python and TypeScript SDKs): none is a `navigate` call. Controlling them requires intercepting requests in the driver, the code that operates the browser. The SDK-level check runs only ahead of a `navigate` to a URL, and it consists of the developer's own policy, passed as `url_policy` in Python or `urlPolicy` in TypeScript.